**Q: Were people skeptical when Austin Lau showed off his Claude Code marketing tools?**

Not according to Anthropic. Its January 26, 2026 article reported that Lau, a growth marketer at the company, had demoed his workflows to colleagues and to customers, and that they all had the same reaction: "why haven't we done this?" Lau had built two workflows with Claude Code. One is a Figma plugin that generates ad creative variations with a single click. The other is a Google Ads copy workflow that helps him brainstorm and refine ad copy and then exports it to upload-ready CSV files.